Both the agent config and the environment config in Claude Managed Agents are built for reuse. The agent config, which holds tools, skills, model and system prompt, is reusable and also versioned. The environment config, which describes the sandbox, is reusable across agents, so several different agents can use the same one. Neither has to be written afresh for each session, the term for a single run.